Halfway through refactoring a mobile app's login screen, Tunde realizes he has no idea which model is doing the work. He has been quitting Claude Code and relaunching it whenever he wants to be sure, which interrupts his concentration each time.

Claude Code has two commands for this that work inside the running session. Typing `/status` shows which model the session is on:

```text
/status
```

Typing `/model` changes it:

```text
/model
```

Checking is worthwhile because the session's model isn't always the one Tunde chose. Claude Code uses the account default if no model was set, organization administrators can block models or override a saved choice, and Claude Code can move to a fallback model when the chosen one is unavailable or a safety classifier flags a request.